**We dropped static Claude API keys in favor of Workload Identity Federation. Can I mark credential security as solved?**

Not on that change alone. The Anthropic tokens that Workload Identity Federation mints are short-lived, so a leaked one does limited harm, but federation is not a full security solution by itself. Anthropic grants access on the basis of a JWT signed by your identity provider, which means the authentication can be no stronger than that upstream provider.

For defense in depth, combine federation with the controls your identity provider already offers. Three to look at are workload identity binding, conditional access and audit logging. Those controls live on the provider's side and sit alongside the federation rules you configure in the Claude Console.